**Q: Two departments at my company each set up their own Claude organization on the same email domain. I thought you could only belong to one. How does it pick for me?**

It doesn't pick, and you aren't limited to one. With organization discovery, the feature that shows matching Team or Enterprise organizations when you sign up with a work email, you see every organization that shares your email domain and is discoverable. You then choose which one to join.

You can also be a member of multiple Team or Enterprise organizations at the same time, so joining one department's organization doesn't prevent membership in the other's.